A backend developer at a tutoring company wants to pull live meeting audio and transcripts onto her own server. She has signed the first connection request and now wonders whether the second socket she has to open needs proof of identity too.

It does. Zoom RTMS uses two WebSockets: a signaling connection (the control plane, for authentication, session control and heartbeats) and a media connection (the data plane, carrying audio, video, transcript, chat and screen share data). The RTMS connection architecture guide in the partner-built Zoom plugin, in the GitHub repository anthropics/knowledge-work-plugins, states that both handshakes require an HMAC-SHA256 signature. She therefore needs a signature for the signaling Handshake Request (message type 1) and for the Media Handshake Request (message type 3), computed with `crypto.createHmac('sha256', clientSecret)` over the client ID, the meeting or session ID and the stream ID.